Three subscription features of Claude Code need more than any claude.ai sign-in: the account must be on a Team or Enterprise plan, which leaves out Pro, Max, and Ultra. Authenticating through a third-party provider or with an Anthropic Console API key does not give access to them. The three features are Claude Approvals, PR Steward, and Code Review.